**Decoding icon colors for background sessions**

A green icon means the task succeeded (Completed), and a red one means it ended in an error (Failed). Yellow signals Needs input, so the session is waiting on you. An icon that animates marks a Working session, where Claude is using tools or producing a response. When the icon is dimmed, the session is Idle and ready for another prompt, while grey marks it as Stopped. These icons start each row of agent view, Claude Code's research-preview screen for background sessions, which you reach with `claude agents`.